Before every unattended Claude Code run, Henrik deletes his list of pre-approved PowerShell and Bash commands, then pastes it back afterwards. He maintains Windows build scripts and wants the automatic review to look at those commands instead of having his allow rules wave them through.

One setting replaces the ritual. In auto mode, a classifier reviews tool calls in place of routine prompts, yet narrow shell allow rules stay in effect by default. Setting `autoMode.classifyAllShell` to `true` suspends Henrik's Bash and PowerShell allow rules while auto mode is active, and also in plan mode while the classifier reviews commands:

```json
{
  "autoMode": {
    "classifyAllShell": true
  }
}
```

The cost is time. In auto mode and plan mode, each command that only an allow rule would have approved waits for a classifier decision. In a Code Mode session, the classifier reviews the code that runs the commands, even with this setting on.